# How to switch thinking off partway through a Claude Haiku 5.5 conversation

Suppose the opening turns of a Claude API conversation needed reasoning and the remaining turns are simple, so you want to send:

```json
{"thinking": {"type": "disabled"}}
```

**1. Check the effort level.** Claude Haiku 5.5 accepts disabled thinking only at effort `high` or below.

**2. Remove `block_binding` from the request.** It works only with `thinking: {"type": "adaptive"}`, and sending it with disabled thinking is a 400. That also removes `drop_block`, the mode that discards invalidated thinking blocks instead of failing.

**3. Remember the blocks already in the history.** The prefix check, which verifies that the conversation before a thinking block is unchanged, still covers them. Either keep the history append-only or strip the thinking blocks from the edited turn onward.

**4. Look for hidden edits.** Send the preserved-thinking beta header alone. An edited history sent this way with thinking disabled was observed to list `thinking_mismatch_allowed`.

**5. Distrust results from Claude Haiku 4.5.** That model runs no prefix check, so a harness that edited freely there can fail on Claude Haiku 5.5. The switch itself is harmless and keeps the earlier reasoning.

**6. Know where the existing blocks came from.** Claude Haiku 5.5 reads thinking from Claude Sonnet 5, Claude Opus 4.8, Claude Haiku 4.5 and earlier models. If the hard turns ran on Claude Opus 5, Claude Opus 5.5, Claude Sonnet 5.5 or any Claude Fable or Claude Mythos model, their blocks are dropped as `model_binding_mismatch`, with a 200 in both `prefix_mismatch_behavior` modes.

If your harness must edit history and you prefer automatic dropping, stay on adaptive thinking.